Claap syncs a user's emails in addition to recording calls, and its plugin in the Claude marketplace lets Claude answer questions across that email. The effect, in the words of Claap's listing, is that "deal context is not limited to what was said out loud." A question about a deal can therefore draw on written messages as well as on spoken conversations.